**Q: Does the risk ranking in the TrueGradient Planning Analysis plugin just sort items by worst accuracy?**

Accuracy is only one of its inputs. The `truegradient-forecast-risk` skill in the TrueGradient Planning Analysis plugin for Claude combines stored TrueGradient data for accuracy, bias, volume contribution and `trust_zone`. With those inputs together, it ranks which items carry the most forecast risk in TrueGradient.

The things it can rank, as named in the plugin's marketplace listing, are products, SKUs, variants, categories, brands, channels and regions. Asking which categories or which channels carry the most forecast risk fits the skill just as well as asking about individual SKUs.